**`claude mcp list` and `/mcp` diagnostics in Claude Code 2.1.219**

`claude mcp list` and `/mcp` began showing the HTTP status and error text for an MCP server that fails to connect in Claude Code 2.1.219. The release also added a warning for MCP config values that carry hidden leading or trailing whitespace. A separate change affected managed MCP allowlists and denylists: their `${VAR}` entries resolve from the startup environment and managed-settings env, and no longer from settings-file env.